If a seller dissolves after closing, plaintiffs pursue the buyer, and if it keeps too few assets to pay remaining creditors, the deal carries bulk-sale or fraudulent-transfer exposure. A buy-side review therefore checks the seller's dissolution plan and retained assets, along with environmental matters and cleanup obligations, pending or threatened tort and products-liability claims, and whether a schedule of assumed and excluded liabilities in the purchase agreement really reaches the known exposures. Claude is told to flag these successor-liability points by `diligence-issue-extraction`, a skill in the corporate-legal plugin of Anthropic's claude-for-legal repository.